**Q: New to this. When the Claude API lists a role's permissions, what does a single permission actually contain?**

Each one says what may be done and to which resource. In the response of the List Compliance Role Permissions endpoint (`GET /v1/compliance/organizations/{org_uuid}/roles/{role_id}/permissions`), every object in the `data` array has three string fields:

- `action` is the action permitted on the resource.
- `resource_id` identifies the resource that the permission applies to.
- `resource_type` gives the type of that resource.

For example:

```json
{
  "action": "claude_code",
  "resource_id": "a1b2c3d4-e5f6-4789-a012-3456789abcde",
  "resource_type": "organization"
}
```

This entry permits the action `claude_code` on a resource of type `organization` with the ID shown.